Marta runs finance operations at a logistics company on Claude Enterprise. Each week she reviews usage by hand and emails anyone who seems to be spending too much, but she wants a real ceiling on a person's spending that a script can put in place.

The Claude API has a method for this in its beta organization reference: Set Spend Limit, called with `POST /v1/organizations/spend_limits`. A spend limit is a cap on metered spend for one scope (what the limit applies to) and one period (daily, weekly or monthly). Marta's script sends an `amount`, a `scope` and optionally a `period`. Since her organization is Claude Enterprise, the scope she sets is `user`, a single member. Claude Console organizations set `organization` and `workspace` limits instead, which is an early access preview requested through the Anthropic account team.